An IT administrator at a logistics firm hears the same complaint from several dispatchers: each time they save a prompt to run every morning, they have to change its permission mode by hand. She wants new ones to begin in **Auto**.

In Claude Desktop on third-party (3P), these saved prompts are scheduled tasks, and the configuration key `autoModeEnabled` decides their starting mode in the Claude tab. From Claude Desktop 19.56994.0 onward, setting it to `true` makes a new task start in **Auto**, whether Claude creates it or the user creates it on the **Scheduled** page. One exception remains: a task that Claude creates in a project chat's thread starts in **Manual**. With the key `false` or unset, new tasks start in **Manual**. **Auto** needs a model that supports it, and releases before 19.56994.0 start every new task in **Manual**.